An engineering manager is deciding whether to give her developers an AI assistant and wants to hear what engineers at another software company thought after using one for programming. Anthropic's customer story about Canva, a design and collaboration platform with over 5,000 employees, reports on this. It lists code generation among the key ways Claude supports work at Canva, and says that Canva's engineers provide "overwhelming feedback about Claude's excellent capabilities" in writing and optimizing code. The feedback covers both producing new code and improving it. The same story credits Claude with boosting engineering productivity at Canva through code generation. This is the engineers' own feedback as reported in Anthropic's account of Canva's use of Claude for Work.